# Decision guide: what to do with a hardcoded value when forking the demo agent

LEARNINGS.md in Anthropic's archived riv2025-long-horizon-coding-agent-demo repository treats hardcoded values differently according to what they represent. Four questions cover the cases below.

**Is it a deployment-specific value in a GitHub Actions workflow?** Move it to a repository variable. In `deploy-preview.yml`, the audit marked two items as must-fix: the top-level `env.AWS_REGION` set to `us-east-1`, and `--stack-name canopy-app-stack` in the CDK deploy step. The second names the Canopy demo project's stack, and the preview deployment fails for any project whose CDK stack is called something else.

**Is it a Makefile default tied to one account?** Remove it and force an error. The `?=` defaults for `AGENT_RUNTIME_ID`, `EXECUTION_ROLE_ARN`, `VPC_ID` and `GITHUB_REPO` pointed at the original deployment, and a deployer who did not override them got the wrong values with no notice. The advice is to substitute an empty string or a sentinel like `REQUIRED_OVERRIDE`, and to add a `check-config` target that validates required variables ahead of `launch`, `update-runtime-env` and `reset`. The suggested pattern:

```makefile
AGENT_RUNTIME_ID ?= $(error Set AGENT_RUNTIME_ID in your environment or Makefile.local)
```

**Is it one setting repeated in several files?** Pick a canonical copy. For the default model, that copy should be the Makefile's `DEFAULT_MODEL`. Either `src/config.py` and `docker-compose.yml` are updated to match it, or `src/config.py` reads `os.environ.get("DEFAULT_MODEL")` at runtime.

**Is it an intentional constant?** Keep it. The label names `agent-building`, `agent-complete` and `tests-failed` in `issue-poller.yml` fall in this group.